**Comparison: always-dispatched and conditional reads in the estate-and-tax-brief skill**

In Anthropic's Claude for Financial Advisors plugin, the estate-and-tax-brief skill gathers data through `claude-for-financial-advisors:source-extract` subagents, each querying one system. The reads fall into two groups.

| | CRM, estate-plan and tax reads | Step 4 platform reads |
|---|---|---|
| Systems | CRM (Wealthbox, Redtail or Salesforce); Wealth.com for both plan and tax | Custodian Schwab; portfolio and alternatives platforms Orion Connect, Addepar, CAIS, iCapital |
| When dispatched | Whether or not tools were found | Only where the platform's tools were found |
| If no tools were found | That part of the brief is written from the read's `NOT CONNECTED` return | No read goes out |

The groups feed different parts of the brief. CRM data supplies the opening, an account of what was discussed and actioned since the last meeting, which keeps the meeting off ground already covered. Step 4 data supplies account titling and beneficiaries, which are cross-checked against the estate plan so that unfunded trusts, titling mismatches and beneficiary gaps appear as prioritized flags.

Both groups are briefed the same way. The skill tells Claude to pass each subagent the household identity, its single system, the field schema, a window for time-bounded reads, and all tool names found for that system, spelled exactly, since a read can call only tools named to it exactly. Wealth.com serves two reads, and each receives its entire tool list.

Dispatch to subagents holds even with a single connected system. According to the skill, running reads at once is the lesser reason; the greater is that each read returns as a block from one system, with uninterpreted fields and a status that means one thing.